**A colleague told me a Claude token is roughly 3.5 characters, full stop. Which models is that true for?**

It is true only for Claude models that predate the newer tokenizer, and only as an approximation for English text. On those earlier models, one token, the smallest unit of text the model handles, represents approximately 3.5 English characters. Claude 4.7 and later models and Claude Mythos Preview are not covered by that estimate. They break the same text into approximately 30 percent more tokens, so dividing a character count by 3.5 would come out too low for them. Characters per token depend on both model and language, and token counting with your intended model gives the exact figure.